`anthropic.MessageNewParams` is the struct that carries a Messages request in the Anthropic Go SDK. Its `Model`, `MaxTokens` and `Messages` fields are set and the struct is passed, after a context, to `client.Messages.New`. That Claude API call returns two values, a message and an error, and the error should be checked before the message is used.

```go
client := anthropic.NewClient()

message, err := client.Messages.New(context.Background(), anthropic.MessageNewParams{
	Model:     anthropic.ModelClaudeOpus5_6,
	MaxTokens: 1000,
	Messages: []anthropic.MessageParam{
		anthropic.NewUserMessage(anthropic.NewTextBlock("How do bees communicate?")),
	},
})
if err != nil {
	log.Fatal(err)
}
```